Tomás manages a restaurant group's catering desk and wants a morning summary in Slack without scrolling through overnight chatter. He has no Claude account.

The first time a member like him opens Claude's DM, the Claude Tag greeting can offer a short brief each morning and a wrap at the end of each day, with two buttons:

* **Start** sets up the two scheduled messages. They read Slack only and bill to the organization inside the same per-member limits as his DMs: 7 days, $50 of usage (or the **Default spend limit** if lower), or 50 sessions. If his 7 days haven't started, pressing **Start** starts them.
* **No thanks** sets up nothing and starts nothing. A message he sends Claude later starts the 7 days.

If Tomás is about to leave for a week, pressing **Start** now would use up his 7 days while he's away.